**Who is allowed to start a new security project?**

A developer at a game studio asks why he cannot set up a Claude Security project for a new backend service. Hiro, who administers the studio's organization, wants to know whether permission to start projects was altered. The Claude Security "Create projects" setting controls whether members may create Claude Security projects.

The Claude Compliance API logs each change to it. From `GET /v1/compliance/activities`, Hiro takes the `ClaudeOrganizationSettingsUpdated` activities and filters their `updates` arrays for the type `claude_security_create_projects_enabled`. The entry's `previous_value` is the setting immediately before the change, and `current_value` is the setting immediately after. Each is an optional boolean or null. A null `current_value` means the setting is not set and its default applies; a null `previous_value` means it was not set earlier and the default applied then. Hiro should report null as "default" rather than as false.